When its agent halts, a seed catalog builder starts a timer and expects the cause within seconds. Sometimes the cause arrives late, and sometimes a request for approval arrives in its place.

A Claude Managed Agents (beta) session with async tools ties both timing and reason to the agent's scripts. If no message comes after a stop, the thread goes idle once each script has ended or needs an answer. The exception is an error that comes as a thread starts to run again.

With no script open, the idle event has the stop's own reason, such as `budget_reached` or `retries_exhausted`. After a refusal, it can have `end_turn`. If a call waits on you, the event has `requires_action`, and `stop_reason.event_ids` names the waiting calls. The builder should drop its timer and branch on the idle event's reason.